**Troubleshooting a rejected call to the Claude Code routine fire endpoint**

The experimental endpoint `POST https://api.anthropic.com/v1/claude_code/routines/{routine_id}/fire` starts a run of a routine, which is a saved configuration in Claude Code on the web. Work through these checks when a call fails.

**401 `authentication_error`.** The bearer token is missing or does not match the routine. Send `Authorization: Bearer <token>` with the token made for this routine in the Claude Code web UI, which begins with `sk-ant-oat01-`. A Claude Platform access token or Developer API key is the wrong credential. So is another routine's token, because each token is limited to one routine and grants no read access.

**No token yet.** Edit the routine, click **Add another trigger** under **Select a trigger**, pick **API**, and click **Generate token** in the modal window. The token is displayed only once, with no way to retrieve it later.

**400 `invalid_request_error` from headers.** `anthropic-version` is required. Any version from `2023-06-01` on works with the same behavior, for example `2026-10-21`. Include `Content-Type: application/json` whenever the request has a body.

**400 from the body.** The `text` string, which carries initial context such as an alert body, a failing log line, or a git diff, is capped at 65,536 characters. A missing body is not the cause, since the body and `text` are both optional. Extra fields are not the cause either, because unknown fields are ignored. A paused routine also returns 400.

**404 `not_found_error`.** The routine does not exist. Compare the path with the URL that the modal window showed when the API trigger was added. The `routine_id` value there has the prefix `trig_` rather than `routine_`.